A batch of 150 photos is too many for one claude.ai message, which takes 20 at most, and too many for one API request to a Claude model with a 200k-token context window, which takes 100. It is within the count allowed for all other models, 600 per API request. Whether the batch goes through also depends on its total size: the first-party Claude API allows 128 MB, other platforms differ, and this request size limit can be reached before the image count limit is.